The pre-February 2026 bot join flow in the partner-built Zoom plugin's bot-authentication reference has three steps for a Meeting SDK bot. It generates the JWT signature with role 0 (participant), optionally fetches a ZAK (Zoom Access Key) token when the meeting admits only authenticated users, and calls `ZoomMtg.join` with the optional `zak` field:

```javascript
const signature = await generateSignature(sdkKey, sdkSecret, meetingNumber, 0);

let zakToken = null;
if (meetingRequiresAuth) {
  zakToken = await getZAKToken(accessToken);
}

await ZoomMtg.join({
  signature: signature,
  sdkKey: sdkKey,
  meetingNumber: meetingNumber,
  passWord: password,
  userName: "Meeting Bot",
  zak: zakToken,  // Optional
});
```